The event inbox, the durable list where events wait to trigger an always-on agent, should track the status of each event, according to Anthropic's guide "Building always-on agents." Events can be deduplicated using unique identifiers supplied by the event source. The guide says a relational database works well, with every event appended as a new row. It recommends starting with one inbox per user, and notes that this can be split further if more parallelism is needed.